**A letter to a new analyst about Claude's code execution sandbox**

Dear Tomás,

You asked what kind of machine runs the analyses when our app calls the Claude API with the code execution tool. Think of a small, sealed Linux computer built mainly for Python. It is an x86_64 (AMD64) container with Python 3.11, one CPU, 5 GiB of RAM and 5 GiB of workspace storage. When you design a task, size the dataset and its intermediate files against those numbers.

Most of your usual kit is there already. You get pandas, numpy, scipy, scikit-learn and statsmodels for data work, sympy and mpmath for mathematics, and matplotlib and seaborn for charts. The utilities tqdm, python-dateutil, pytz and joblib are installed too. From the shell, Claude can use tools such as sqlite, rg (ripgrep), fd and bc, and it can unpack archives with unzip, unrar or 7zip.

The seal is what will change your habits. Internet access is turned off completely for security, and no outbound request is allowed. A script that downloads a public dataset on its first line will not work there, and Claude cannot fetch or install a missing package while it runs. Whatever isn't pre-installed isn't available, so plan each analysis around the libraries that ship with the container.

The same goes for our own machines. The container is isolated from the host system and from every other container, and code inside it can touch files only in its workspace directory. Like the Files API, it is scoped to the workspace that made the request.

Welcome aboard,
Ingrid